# Worked Example: One Advisor Consultation on a Refunds API Design

The Claude Cookbook notebook on advisors, published July 23, 2026, ran a Claude Managed Agents session under the `managed-agents-2026-04-01` beta. An advisor is a more capable model, named in the agent's roster, that the working model can consult mid-turn. The notebook's working model defaults to `claude-sonnet-5-5`, and the recorded run listed its advisor as `claude-opus-5`. The task was to design a refunds API that stays safe when mobile clients retry.

**What the client saw.** The advisor's delivery arrived redacted on the event stream, so the client had no advice text to display. The working model nonetheless reported that it had folded the feedback into its design, for instance by turning idempotency into a stored resource with a claim, execute and finalize lifecycle. The turn ended with `stop_reason=end_turn` after a single consultation.

**What it cost.**

| Scope | Input tokens | Output tokens | List cost |
|---|---|---|---|
| Advisor consultation | 603 | 2,468 | $0.07 |
| Whole session, advisor included | 15,553 | 8,491 | $0.21 |

**What it produced.** The agent saved its design to `/mnt/session/outputs/design.md` using the `write` tool. That call is stored in the event log as an `agent.tool_use` event whose input holds the file content, so this Python loop recovers the document:

```python
BETAS = ["managed-agents-2026-04-01"]

design = ""
for ev in client.beta.sessions.events.list(session.id, limit=1000, betas=BETAS):
    if (
        ev.type == "agent.tool_use"
        and ev.name == "write"
        and ev.input.get("file_path", "").endswith("design.md")
    ):
        design = ev.input["content"]
```

Here `client` is `anthropic.Anthropic()` and `session` is the created session. The loop overwrites `design` on every match and never breaks early, which leaves the last write in place if the agent revised the file.